A backend developer wants the listing and downloading of saved creatives to go to a database endpoint other than production, and she wonders whether changing it will also redirect image and video generation.

In the QuickDesign CLI (`@quickdesign/cli`), the variable for this is `QUICKDESIGN_SUPABASE_URL`. It overrides the Supabase REST base, the address used to reach the Supabase project over REST. When it is unset, the CLI uses the production project.

Its reach is narrow: only the `design` subcommands use it. Those are the commands that list, fetch, archive and download saved designs, such as:

```bash
quickdesign design list --limit 10
quickdesign design download <id> -o ./out.jpg
```

Commands outside the `design` group, including `image generate` and `video generate`, do not use `QUICKDESIGN_SUPABASE_URL`. The QuickDesign API base URL has its own separate override, `QUICKDESIGN_BASE_URL`.